**Migration note: moving an MCP connector call behind an MCP tunnel (Python SDK)**

A service that already reaches a remote MCP server through the Messages API's MCP connector changes very little when that server moves into a private network behind an MCP tunnel, a research preview feature of Claude Platform. The body and the `anthropic-beta` header keep the standard MCP connector format.

*What changes.* Only `url` is specific to the tunnel. Its host becomes `<subdomain>.<your-tunnel-domain>`. For a server routed under the subdomain `echo`, the request looks like this:

```python
import anthropic

client = anthropic.Anthropic()

response = client.beta.messages.create(
    model="claude-opus-5-6",
    max_tokens=1000,
    messages=[{"role": "user", "content": "Use the hello tool to greet tunnel."}],
    mcp_servers=[
        {
            "type": "url",
            "url": "https://echo.YOUR_TUNNEL_DOMAIN_HERE/mcp",
            "name": "echo",
        }
    ],
    tools=[{"type": "mcp_toolset", "mcp_server_name": "echo"}],
    betas=["mcp-client-2025-11-20"],
)

print(response)
```

*What the server decides.* The path belongs to the upstream MCP server. The tunnel's proxy, the routing component inside your network, forwards it untouched. The `/mcp` above matches FastMCP's `streamable-http` transport. A different server might listen on `/` or on a custom path, so check that server's documentation before copying the example.

*What must be carried over.* Server authentication does not go away. The tunnel encrypts traffic on its way to the MCP server but does not log in to it. If the server needed an OAuth or bearer token before the move, keep sending it through the connector's `authorization_token` option, exactly as for any other MCP server. Setting up OAuth on each MCP server remains your organization's task.